Claude Opus 5.5 is an Anthropic model that was released on September 22, 2026. Its lifecycle status on Claude Platform is "Active (legacy)", which means developers can still call it even though a newer Opus model has replaced it as the current one. That newer model is Claude Opus 5.6, and Anthropic suggests that users of Claude Opus 5.5 consider migrating to it. A migration guide covers what changes between the two versions.